Taskrabbit Booking Assistance, the Taskrabbit MCP connector on the Claude marketplace, provides Claude with three tools:

- `check_service_availability`
- `generate_deep_link`
- `list_supported_services`

The connector as a whole lets Claude check service availability and pricing in the user's location and, when a service is available, connect the user with a booking link.